Passing a class for structured output, as in `output_format=Order`, produces no deprecation notice on the beta helpers of the Anthropic Python SDK v1. The class form became the sole accepted value for that argument, so the `DeprecationWarning` that 0.x attached to it was dropped. The helpers concerned are `beta.messages.parse()`, `beta.messages.stream()` and `beta.messages.tool_runner()`.

```python
client.beta.messages.parse(..., output_format=Order)
```